Users of Tableau, Looker or Power BI will not find an included server for their tool in the finance plugin from Anthropic's knowledge-work-plugins repository. The reason given in `finance/CONNECTORS.md` is that no supported MCP servers exist yet for this category, so the three products appear only under "Other options". The category in question is analytics / BI, written in plugin files as the placeholder `~~analytics`.